**Which rows, if any, should I filter out before calculating per-token rates from Claude's usage and cost reports?**

Filter out the rows whose `service_tier` is `priority`. In the Usage and Cost Analytics API, the token cost of those rows reads zero, so dividing cost by tokens yields no meaningful rate for them. Group both `GET /v1/organizations/analytics/cost` and `GET /v1/organizations/analytics/usage` by `service_tier` along with `model`, which puts priority traffic in rows of its own, then drop those rows from both sides. Without that grouping, priority tokens would sit in your denominator with no cost in the numerator, and the derived rate would come out too low.